**How can I verify that my cost breakdown by project and cost code isn't missing rows?**

Compare it with an ungrouped total. Take your Usage and Cost Analytics API cost request and drop both group-by values, `claude_project_id` and the project tag (a label on a claude.ai project, such as `tags.claude_project[cost_code]`). You get one row covering the entire range. In the Python SDK:

```python
client = anthropic.Anthropic()

rows = client.beta.organization.analytics.cost.list(
    starting_at="2026-11-01T00:00:00Z",
    ending_at="2026-12-01T00:00:00Z",
    limit=1000,
)

for row in rows:
    print(row.cost.amount)
```

Sum `amount` (`Amount` in C# and Go) over all rows of the grouped report, across every page. The sum should equal this total, except for rounding in the last few decimal places. Grouping by project or project tag is in beta, for Claude Enterprise organizations with access to project tags.